**What should I tell my team before we attach a customer-managed key?**

*First time doing this. It's on Claude Platform, as part of our Enterprise Frontier Safeguards (EFS) beta setup.*

Give them three warnings:

1. Attaching the key is permanent.
2. It turns off some features, so check what's turned off before you attach it.
3. The workspace then depends on the key. On Claude Platform, if the key is revoked or disabled after it has taken effect, requests can keep succeeding for up to an hour. After that, requests to the workspace fail.

The third point can mislead people: a successful request shortly after someone disables the key doesn't show that the workspace is unaffected. On a workspace that already serves traffic, the key can take up to a day to take effect.